`isDesktopExtensionEnabled` and `isDesktopExtensionDirectoryEnabled` are enterprise policy settings that affect desktop extensions, the packaged local MCP servers in Claude Desktop. Enterprise policy controls at the user-machine level override any in-app controls, meaning the blocklist and the allowlist. An organization that wants to use an in-app control must make sure that neither setting is set to "false", so that the allowlist can populate the available registry.